**Q: I've been hunting through the Claude app on my phone for our company's help contact. A coworker swears it's in settings. What am I missing?**

You're missing nothing: the internal help contact doesn't appear in the Claude mobile apps. Your coworker may well have seen it elsewhere. Outside the mobile apps, members find it in Settings > Account as "Your organization's help contact," with an email address and a name if one was added.

This is the person or team inside your organization to contact about access, seats, and features the organization manages. It's available on Claude Team and Enterprise plans, where a Primary Owner or Owner sets it. With no contact set, members see the Primary Owner's name and email.